**The go-ahead before a pilot run**

The go-ahead is the explicit OK that must come before an eval of a Claude application makes its first paid call. It applies to a pilot too: a pilot is a small trial run, and its calls are still paid. Design questions that remain open, the grading rubric among them, get settled and approved first. Starting a run while one of them is unresolved costs the trust of the eval's owner faster than it costs tokens.